**Say I use a Claude API feature that has to hold on to my data, and I never tell Anthropic anything about training either way. What happens?**

Your data stays out of model training. Anthropic commits that data retained by a Claude API feature is never used to train models without the customer's express permission, and saying nothing is not express permission.

Storage and training are separate questions. Some features necessarily store data in order to work, but using such a feature doesn't make the stored data available for training. That requires you to give permission expressly.